If an agent keeps being sent back for revision and the feedback seems erratic, inspect the wording of what it is graded against. In Claude Managed Agents (beta), an outcome runs an iterate, grade and revise loop, and the grader scores every criterion on its own, so vague criteria make that loop noisy. The repair is to swap a line like "data looks good" for something explicit and gradeable, such as "CSV has a numeric `price` column". These lines live in the `rubric` field of `user.define_outcome`.